# How the Early Reachability Audit Is Carried Out

`early-reachability-audit.md` defines stage 2 of the attack-surface-analysis pipeline in the Claude Security plugin for Claude Code (repository anthropics/claude-plugins-official). The rules in the skill's SKILL.md apply throughout. The target is sensitive and complex code reachable pre-authentication, 0-click (with no victim action), or ahead of the protocol transition that should gate it, regardless of the configuration required. The stage asks the following of Claude.

**Recover the authentication boundary from the code.** This is the point where the peer's identity is established. If authentication is optional or off by default, configuration determines whether the boundary exists, and it is recorded as configuration-created. In that case, report measurements for the default configuration and also for the boundary-maximizing one, which enables the strongest authentication the program supports.

**Recover the protocol state machine from the code.** Then compare the message ordering that is implemented with the ordering that is required.

**Record the origin of each required ordering.** Use spec-verified when it was checked against a copy of the protocol's written definition inside the target; documentation fetches are not permitted, and nothing outside the target is read. Use spec-recalled when it was quoted from knowledge without such a copy. Use code-reconstructed when it comes from declared intent in state enums, assertions, comments or the handling of the symmetric peer. With no written definition and no declared intent, the message type is unconstrained. State plainly that recalled and reconstructed requirements are weaker evidence.

**Prove each claim.** Every statement that a path is reachable needs a recorded trace.

**Produce the inventory.** The deliverable is a ranked audit inventory that distinguishes early reachability the developer intended from early reachability that was unintended.